**Q: I assumed `--scope project` would put the marketplace into the repo's settings too. Why does my terminal say it was declared in user settings?**

That's the expected result. Take this Claude Code shell command (v2.1.292 or later):

```bash
claude plugin install deploy-helper --marketplace your-org/plugins --scope project
```

A marketplace that this command newly adds is declared in your user settings regardless of `--scope project`. Your terminal prints `Added marketplace: <name> (declared in user settings)`, and the plugin install follows.

If you had already added a marketplace from that same source, Claude Code reuses it. A new marketplace also doesn't bypass admin rules: it goes through the same organization policy checks that `claude plugin marketplace add` applies.